**Ramp limit versus rate limits for Claude Opus 5.6**

The ramp limit for Claude Opus 5.6 is its own, separate from that of other models, and it is the reason to move heavy traffic over gradually. Rate limits work differently. On the Claude API, Claude Opus 5.6 and Claude Opus 5.5 share them, and any custom limits your organization has are part of what is shared. When planning a migration, treat these as two constraints: one held in common with Claude Opus 5.5, one specific to Claude Opus 5.6.